**Adding verification to a skill you can't modify**

When a Claude Code skill cannot be edited, a check can still follow it: write a custom skill that calls the original first and your verification skill second. Delba de Oliveira's July 22, 2026 article shows this with two lines that run /simplify and then a check named /verify-no-public-api-changes:

```
Run /simplify on the current diff first.
When /simplify finishes, invoke /verify-no-public-api-changes.
```

She presents this wrapper, a form of skill chaining, as the file `.claude/skills/safe-refactor/SKILL.md`.